A team that wants Claude to call tools from code has to decide where that code runs. On its own infrastructure, it can run the code locally in the application, which is client-side direct execution, or in a restricted container, which is self-managed sandboxed execution. It can also leave the containers to Anthropic, which is Anthropic-managed execution on the Claude API. All three implement one general pattern, called programmatic tool calling.